The first launch of a local stdio Model Context Protocol (MCP) server can take a while, because `npx` has to download the package. If that runs past Claude Code's startup timeout, the connection times out. Giving the server more time means starting Claude Code with a higher limit, expressed in milliseconds, through the `MCP_TIMEOUT` environment variable. From a bash shell, run `MCP_TIMEOUT=120000 claude`. The PowerShell equivalent is a single line: `$env:MCP_TIMEOUT = "120000"; claude`.